**Added hosts with a wrong value in `.env` (MCP tunnels, own server certificate)**

An added host is a Docker Compose host that was added from the first host of a Claude Enterprise MCP tunnel install. When the install uses your own server certificate, an added host whose `.env` has a wrong `TUNNEL_DOMAIN` or `TUNNEL_ID` keeps taking calls and fails them. Correct `.env` on each such host. If the tunnel ID is new, store a connect token there as well; it goes in `data/connect-token`. Research preview tunnels must run release 3.0.0 or later for this procedure.